**Claude button measurements at 14-pixel text**

The Claude button for Claude Platform OAuth (beta; it can change) has these measurements at its default 14-pixel font size, on a page whose root font size is 16 pixels:

| Part | Size |
| --- | --- |
| Height | 40 pixels |
| Padding | 8 pixels above and below, 12 at the sides |
| Corner radius | 8 pixels |
| Border | 1 pixel |
| Logo | 20 by 20 pixels |
| Logo-to-words gap | 10 pixels |
| Text | 14 pixels, weight 500, system sans-serif font |